**Following a Centralized Management setup from start to finish**

A parent organization's Centralized Management setup can be started, have its proposed administrators changed, have its remaining organizations force approved, and then complete or be abandoned. Each of these changes is logged in the Claude Compliance API activity feed, with `parent_organization_id` showing which parent's setup was affected. The activity type to look for in `GET /v1/compliance/activities` results is this one:

```json
{ "type": "parent_organization_centralized_management_setup_updated" }
```